During a tidy-up of encryption keys, an engineer at a ride-scheduling service plans to point every bucket at one shared key and destroy the leftovers. Among them is a Cloud KMS key created by `customer-bucket-setup-gcs.tf`.

That key encrypts the Google Cloud Storage bucket used for customer-owned storage, part of Enterprise Frontier Safeguards (beta) on Claude Platform. The bucket holds a workspace's Sealed Safety Data, and the Terraform file from the Claude Console created it together with an `HSM` key.

The tidy-up has to skip both the bucket and the key. The bucket's default key must stay as the file set it. The key and its versions must not be disabled or destroyed, and the key's grant to Cloud Storage must remain. Disabling or destroying the key or its versions, or removing that grant, would leave objects unreadable.